Overnight jobs that Claude runs for a wholesale florist finish on time, but the developer's tracing dashboard shows nothing for them. She has rechecked her collector's address twice and is about to rebuild it.

The collector isn't the cause. The florist uses Claude Enterprise with customer-managed encryption keys (CMEK), under which its own key encrypts its data, and in that setup OpenTelemetry export from Cowork sessions in the cloud is off. OpenTelemetry export is the feature that sends Cowork activity to a monitoring system.

In the unified Claude experience, which brings chat and Cowork together, the gap includes cloud runs of scheduled tasks and the part of a chat that runs in the cloud. Her overnight jobs are cloud runs of scheduled tasks, so alerts that wait for their exported activity should be removed or based on another signal.